**Reviewing a feature branch instead of the default one**

An agent asked to review unmerged work needs the feature branch, yet a GitHub repository attached to a Claude Managed Agents session (beta, `managed-agents-2026-04-01`) uses its default branch when nothing else is specified. Naming the branch fixes that, and a commit SHA can be given instead with `{type: "commit", sha: "..."}`. Both are values of the `checkout` key on the `github_repository` resource.

```json
"resources": [
  {
    "type": "github_repository",
    "url": "https://github.com/owner/repo",
    "authorization_token": "ghp_...",
    "checkout": { "type": "branch", "name": "feature-login" }
  }
]
```